**`/config`, `/doctor` and `/stats` in Claude Code 2.1.6**

`/config`, `/doctor` and `/stats` each gained a feature in Claude Code 2.1.6 on January 13, 2026. `/config` received search for quickly filtering settings. `/doctor` received an Updates section that showed the auto-update channel and the available npm versions (stable/latest). `/stats` received date range filtering, where pressing `r` cycled between Last 7 days, Last 30 days and All time.